# The termination-review skill: purpose and outline

Anthropic's GitHub repository anthropics/claude-for-legal includes a plugin called employment-legal, titled the Employment Counsel plugin. One of its skills, invoked as `/termination-review`, reviews a planned dismissal in three areas: detecting high-risk flags, handling severance and release, and working out final pay timing by jurisdiction. Its argument is a description of the termination or attached documentation. The skill is meant for moments when a user says "reviewing a termination", "can we fire this person" or "term review", or simply describes a termination scenario.

The skill gives its rationale in two sentences: "Most terminations are fine. A few are lawsuits waiting to happen." Its checklist exists to catch the second kind before the decision is final. It also sets a limit on itself, saying that it does not state the law. Jurisdiction-specific rules and release consideration periods are not stored in the skill; they are researched and cited each time a review is done.

What is stored is the employer's own practice. The skill tells Claude to start by loading this configuration file:

```
~/.claude/plugins/config/claude-for-legal/employment-legal/CLAUDE.md
```

From it come the termination review triggers, high-risk flags, severance practice and jurisdiction rules. Claude is then told to walk the checklist and check every high-risk flag, to determine final pay timing for the employee's jurisdiction, and to deal with severance and release if they apply.

One rule governs the outcome. If any high-risk flag fires, the skill directs Claude to escalate according to the table in that configuration file and not to proceed without sign-off. The timing is explicit: escalation happens before the termination goes ahead, not after it.